`https://platform.claude.com/docs/en/build-with-claude/overview.md` opens the Features Overview of Claude Platform. The page lists the platform's features and states two things about each: what the feature is for and where it is available. It therefore serves both the question of which feature matches a need and the question of whether that feature is offered where a developer works.